A gateway administrator at an agency wants most staff to see negotiated rates in Claude Code, but external contractors should see list price, and one subsidiary has rates of its own. All three groups have separate managed policies on the same Claude apps gateway.

On Claude Code v2.1.268 or later, the gateway adds its `pricing` rates to each policy as the `modelPricing` managed setting, and each policy's `cli` block can change that.

For the contractors, she sets `modelPricing` to `{}` in that policy's `cli` block, which opts the policy out so its developers stay at list price. For the subsidiary, she sets `modelPricing` with its own `multiplier` or `overrides`. The gateway keeps that setting whole and adds none of its own rates to it. The staff policy leaves `modelPricing` unset and receives the gateway's rates.